**Two of us are stuck setting up Claude Models on Google Cloud (Anthropic managed). I see "Signed in as a different account" and my coworker sees "Access blocked". Same problem?**

These are separate problems with separate fixes.

Yours, "Signed in as a different account", shows up after following the setup link that Anthropic emails during organization setup. You can clear it yourself: click **Log out and continue**, then use the contact email address that was entered in the Anthropic setup flow.

Your coworker's "Access blocked" message appears on a Google page, and it takes an administrator to resolve. Have them ask your Google Workspace or Cloud Identity administrator to allow the Claude Console, Anthropic's web console, in Google Workspace.